Staff at a city planning office point Claude Desktop at project folders scattered all over their drives, and the help desk loses time hunting for the results. Lena, their organization owner in Claude for Government, would like everyone to choose from one agreed location. The **Allowed workspace folders** setting controls which folders members can pick as a project folder in Claude Desktop. Its default is **Any folder**, which explains the scatter.

Lena opens **Sessions and access** on the **Config** page and lists `~/ClaudeWork`. The `~` stands for each member's home folder on both Windows and Mac, and subfolders of a listed folder are included. The setting does not stop the shell commands Claude runs in a Code session from reading files elsewhere on the device.